Calling attention to a support can make it read as a crutch, which signals to a student that expectations have been lowered. Two phrasings serve as examples of the problem: "Here is a sentence starter" and "Use this if you need it". Claude is instructed to keep such wording off worksheets made for students below proficiency level. The instruction comes from the output contract of the `k12-lesson-differentiation` skill, part of the `anthropics/k12-teacher-skills` GitHub repository published by Anthropic.